Two tool names, `airbnb_search` and `airbnb_listing_details`, appear under the Tools heading of one entry in the plugin marketplace on claude.com, and they are the only tools shown there. The entry is for a Desktop Extension that searches Airbnb listings and gets detailed property information for Claude. That extension is called Airbnb Search & Listings.